**Q: Our LLM gateway can't pass the provider's Auto mode review through yet. Is there a way to keep Auto mode working in Claude Desktop while we fix it?**

Yes, temporarily. Set `inferenceGatewayAutoModeServerChecks` to `false`, which turns off **Server-side Auto mode checks**. Claude Code's built-in safety check then reviews Auto mode's actions in place of the model provider behind the gateway. The same change also stops the review of shell commands in **Manual** mode.

Leave the setting off only until the gateway meets the requirements. The built-in safety check ends for all organizations on February 16, 2027, at 10 AM Pacific Time (18:00 UTC), and Auto mode relies on the provider's review after that. Devices that a Claude apps gateway configures are an exception: the setting can't be turned off there.